Any message containing "works with" goes to a single inbox at a company that makes shipping label printers. Inside it, an owner's printer has failed since an operating system update, a shopper asks whether the device takes a certain label roll, and a programmer wants to connect outside warehouse software.

In Anthropic's example user intent categories for ticket routing with Claude, compatibility shows up three times, under three different intents:

- Compatibility issue, under technical issue.
- Product compatibility questions, under product information.
- Third-party compatibility inquiries, under integration and API.

A developer who builds the classifier on the Claude API can borrow this split. The failing printer fits the first, the shopper's question fits the second and the programmer's request fits the third. Giving Claude the three category and subcategory pairs, each well defined, lets one crowded inbox become three queues that reach different teams.